Dmitri wants a second opinion on a tricky migration script, once, before he keeps pushing small cleanups. His repository doesn't review automatically, and he isn't sure which comment to type.

Claude Code Review accepts two comment commands with different costs. For one review that doesn't subscribe the pull request to future pushes, he comments:

```
@claude review
```

The other command is:

```
@claude review always
```

When the repository's **Review runs** setting is **Once after PR creation** or **Manual (@claude review)**, that second comment opts the pull request into push-triggered reviews, so additional cost accrues per push from then on. In **After every push** mode, pushes already trigger reviews, and the subscription leaves per-push cost unchanged. Dmitri's cleanups would each add cost under `always`, so the plain command fits.